A warehouse inventory assistant builds its Claude requests from deeply nested Python dictionaries, and the developer keeps losing track of which level each retrieved record belongs in.

The Anthropic Python SDK offers typed params for Messages API content blocks in `anthropic.types`: `SearchResultBlockParam` for citable retrieved content, `TextBlockParam` for text, `ToolUseBlockParam` for Claude's tool call, and `ToolResultBlockParam` for the tool's reply. When a tool returns a search result, the `SearchResultBlockParam` goes inside the `content` list of the `ToolResultBlockParam`:

```python
from anthropic.types import (
    SearchResultBlockParam, TextBlockParam,
    ToolResultBlockParam, ToolUseBlockParam,
)

call = ToolUseBlockParam(
    type="tool_use", id="toolu_01A09q90qw90lq917835lq9",
    name="search_knowledge_base", input={"query": "pallet storage"},
)
reply = ToolResultBlockParam(
    type="tool_result",
    tool_use_id="toolu_01A09q90qw90lq917835lq9",
    content=[SearchResultBlockParam(
        type="search_result",
        source="warehouse-handbook",
        title="Storage Guide",
        content=[TextBlockParam(type="text", text="Pallets go in aisle 4.")],
        citations={"enabled": True},
    )],
)
```

The `call` block belongs in an assistant message, and `reply` belongs in the user message after it.